Raw data, webinar, AI companion, whiteboard and QA/polling share a place in the architecture of the Zoom Meeting SDK's Electron wrapper. A developer looking for whiteboard or polling in the wrapper's layers will find them in this group and not among the example feature controllers. The partner-built Zoom plugin for Claude labels the group "optional modules" in its Meeting SDK Electron architecture guide.